Claude Tag sessions started in Slack were added to the Compliance API, according to the Claude Code 2.1.323 changelog. The addition is for Enterprise plans and was announced as a beta. It offers two operations: listing the sessions and reading their transcripts. The entry covers the Claude Tag sessions that began in Slack, and it appears among that release's Claude Tag items.